**A `.mcp.json` server is waiting for your approval**

A project can define MCP (Model Context Protocol) servers in its `.mcp.json` file, and Claude Code asks you to approve those project-scoped servers. The prompt appears when you run `claude` in your terminal from the project folder. Until you approve a server there, Claude Code labels it with this status:

```
⏸ Pending approval (run `claude` here and approve when asked)
```

The label reflects a configuration decision, so `claude mcp get <name>` displays it without connecting to the server.